A technical writer, Kenji, wants to load his team's long style guide into a memory store, and he also wants a blank placeholder document for notes that don't exist yet. He needs to know how much text fits and whether a blank document is allowed.

Both answers come from the `content` argument of `anthropic_beta_bedrock_memory`, the Anthropic Terraform provider's resource for a text document inside a memory store. `content` is required and holds the memory's UTF-8 text. Its maximum size is 100 kB, which means 102,400 bytes, so Kenji measures his style guide in bytes and splits it across several memories if it is larger. For the placeholder he cannot drop `content`, because it is required, but passing `""` creates an empty memory:

```terraform
resource "anthropic_beta_bedrock_memory" "example_beta_bedrock_memory" {
  memory_store_id = anthropic_beta_bedrock_memory_store.example_beta_bedrock_memory_store.id
  content         = ""
  path            = "/projects/foo/notes.md"
}
```